# File reference for the Claude Code Migration Kit's dependency-map step

Each entry below is a file that `prompts/01-dependency-map.md` in the Claude Code Migration Kit uses or produces.

**`scripts/depmap_python.py`, `scripts/depmap_ts.mjs`, `scripts/depmap_c.py`.** These starter scripts ship with the kit and implement the prompt's contract for a mapping script. The kit recommends adapting one over starting from nothing. The contract asks for a deterministic parser of imports, include directives or build files that writes one edge per line. Agents reading files and reporting imports are ruled out, because the result differs on every run and so cannot be verified.

**`migration/depmap/order.txt`.** This holds the migration order and is the input to manifest generation.

**`scripts/make_manifest.py` and `migration/manifest.tsv`.** Once a review round of the map is clean, the script turns the order into the work manifest, which prompt 04's queue reads:

```
python3 scripts/make_manifest.py --order migration/depmap/order.txt --out migration/manifest.tsv --sub '<source prefix>=<target prefix>' --sub '<source ext>=<target ext>'
```

The substitutions express the rulebook's naming rules (§4), and Claude reports the number of units from `wc -l` instead of narrating a total.

**`migration/cost-log.tsv`.** Claude appends one timestamped line for the step and creates the file when it is missing. The columns are `step`, `timestamp`, `wall_clock_min`, `tokens`, `subagents` and `model`. Real values go in where available and `unknown` elsewhere, separated by tabs with no `key=` prefixes. The prompt gives this valid row, noting that the step number and values vary while the format does not:

```
3	2026-06-11T14:02Z	21	2035336	35	claude-sonnet-4-6
```